MGT Quoting, a Claude marketplace plugin that licensed insurance agents use to quote MGT small-business commercial insurance, provides eight tools. Its listing names them in this order:

- `appetite_check`
- `create_quote`
- `edit_quote`
- `get_product_create_schema`
- `get_quote_schema_catalog`
- `get_quoting_plan`
- `resolve_business_classification`
- `validate_quote`

The plugin as a whole lets an agent check appetite, classify the business, and create, edit and validate quotes from Claude.